**Get Connector Usage: header and response shape**

Get Connector Usage is the Claude API analytics endpoint at `GET /v1/organizations/analytics/connectors`. It accepts an optional `anthropic-version` header and responds with a `data` array whose elements are `AnalyticsConnectorActivity` rows. One row covers one connector and holds its per-product metrics, its user counts, its authentication counts and its tool-call counts. The endpoint is open to organizations on a Claude Enterprise plan, and the calling API key needs the `read:analytics` scope.

```
GET /v1/organizations/analytics/connectors
```